**The conceptual topics of "Building effective human-agent teams (beta)"**

Claude Academy offers a course on teams in which people and AI agents work together. Its full title is "Building effective human-agent teams (beta)", and the course is labeled as beta.

The outline opens with the idea of multiplayer AI. Its first two entries, "The shift to multiplayer" and "Why multiplayer AI matters", deal with the move toward multiplayer AI and the reasons that the move is significant.

Attention then turns to the agent. The entry "What makes an agent a teammate" is followed by one phrased as a question: "How is a multiplayer agent different from traditional AI tools?" A learner who wants to compare a multiplayer agent with a conventional AI tool will find that comparison among the course's stated subjects.

After the agent comes the team as a whole. "What a strong human-agent team looks like" takes up the picture of an effective team made of humans and agents, which is the theme that gives the course its name.

At the end of the course there is one assessment, the course quiz. Claude Academy marks it "Quiz 1 of 1" and lists it at 4 minutes. The item that follows the quiz, and the last one in the outline, is a completion badge.